**Q: Am I right that the agent has no way to see the environment key in the Cloudflare Worker sandbox demo (anthropics/claude-quickstarts)?**

Yes, according to the demo's README. The environment key, which is the credential used to poll the self-hosted environment's work queue, stays in the Worker and the Durable Object, and both are code that you, the developer, wrote. The README gives two reasons the agent cannot read it: the agent's bash tool is a stub, and its filesystem is only a `Map` held in the Durable Object. In its explanation of where the key lives, the README also states: "No org API key is involved anywhere."